**What a legal-summary request to Claude contains**

Five things go into a summarization request in the Claude Cookbook's August 2024 summarization guide: the model `claude-sonnet-5-5`, an output limit that defaults to 8192 tokens, a legal-analyst role in the system prompt, one user message holding the prompt, and a stop sequence matching the closing summary tag. In Python these become the `model`, `max_tokens`, `system`, `messages` and `stop_sequences` arguments of the Messages API method `client.messages.create`:

```python
def basic_summarize(text, max_tokens=8192):
    prompt = f"""Summarize the following text in bullet points. Focus on the main ideas and key details:
{text}
Wrap your entire summary in <summary></summary> tags.
"""
    response = client.messages.create(
        model="claude-sonnet-5-5",
        max_tokens=max_tokens,
        system="You are a legal analyst known for highly accurate and detailed summaries of legal documents.",
        messages=[{"role": "user", "content": prompt}],
        stop_sequences=["</summary>"],
    )
    return get_text(response).split("<summary>", 1)[-1].strip()
```

The helper `get_text` supplies the reply's text.